A trainer is preparing a first-week class on Claude Desktop and wants to tell new staff when a pop-up will ask their permission. With Claude for Government at its defaults, he can name these moments.

Claude prompts for each web search. In Cowork, the mode for longer tasks with a local workspace folder, it prompts when Claude asks to add another folder to the session. It also prompts for connector actions, which are calls to the tools of connected services.

The connector rule has a version-dependent exception. In Claude Desktop 20.3155.0 or later, some read-only tools, such as those of the Microsoft 365 connector, do not prompt by default. A student on such a version may see no question for those tools, while a student on an earlier version is asked. In Chat and Cowork, web page fetches run without a prompt.